# Briefing: How RBAC Roles Govern Connector Use in the Claude API

The beta organization part of the Claude API includes an endpoint for seeing how an organization's RBAC Roles (RBAC stands for role-based access control) relate to a single Connector. The endpoint is called List Connector RBAC Roles, and it is a GET request:

```
GET /v1/organizations/connectors/{connector_id}/rbac_roles
```

The `connector_id` segment of the path names the Connector being examined. For that one Connector, the endpoint lists what each of the organization's RBAC Roles grants.

The object type documented with this endpoint is `BetaConnectorRBACRole`. Each such object takes one RBAC Role that belongs to the organization and pairs it with what that role grants for the connector.

Three rules determine what those grants mean in practice.

First, their reach is limited. RBAC Roles restrict only the members whose organization role is `managed`. A member's organization role is therefore a separate matter from the RBAC Roles that the member holds, and it decides whether RBAC Roles limit that member at all.

Second, one grant is enough on the RBAC side. A `managed` member can use the connector when any RBAC Role held by that member grants it, so the member's roles do not all have to grant it.

Third, the connector's own settings remain in force. Its `enabled` switch and its `tool_policies` still apply to a `managed` member who holds a granting role. A grant shown in a `BetaConnectorRBACRole` object is one part of the access picture, and those two connector settings are the other parts.